`include.path` and `core.attributesFile` are git settings that can stop Claude Code from uploading a local repository bundle for `claude --cloud` on macOS, Linux, and WSL. If your git configuration includes a file inside the checkout, such as an `include.path` entry pointing into the repository, move that file outside the working tree or remove the include, then retry. Claude Code also refuses the upload when it can't follow a setting that affects which attribute rules apply to your files, such as `core.attributesFile` set in an included config file. That refusal message names the setting and the fix.